# Recovering older reasoning at the price of newer reasoning

Thinking blocks that became invalid because your code altered the content ahead of them are not lost for good. With a preserved-thinking model like `claude-sonnet-5-6` on the Claude API, they pass again once that content is restored. The trade is that blocks Claude wrote after the alteration now fail, and you must either delete them or keep having the API drop them through `prefix_mismatch_behavior` set to `"drop_block"` (header `anthropic-beta: thinking-binding-controls-2026-08-01`). This approach, undoing the change, is an option when the change was made recently.